Your AI security server may someday parse a frame naming a client or a reason that didn't exist when you wrote the code. Carry on as though that `source.client` or `reason` were `null`. Two objects in Inference hooks (Claude Enterprise only) have their own substitutes when their `type` is new to you: read such a `content` object as `not_sent`, and read such a `sensitivity_labels` object as `not_checked`.